The `portfolio-status` skill in the litigation-legal plugin of Anthropic's claude-for-legal repository raises the flag "Hold not issued on active litigation." Resolving that flag is the job of a second skill in the same plugin, `legal-hold`, which drafts the legal hold notices that tell custodians to preserve documents and communications potentially relevant to a matter.